When a single turn might append 20 blocks or more, a Claude Messages API conversation risks losing contact with its last cache write, because the backward search from the newest breakpoint ends before reaching it. The search cannot create an entry after the fact; it only discovers what previous requests stored. Preparation has to come early, with an entry building up near that position ahead of need. The way to get it is a second `cache_control` breakpoint placed there from the beginning.